**Claude is halfway through a task in the desktop app and I want to ask it something. Can I do that without throwing the task off course?**

Open a side chat. In the Claude Code desktop app redesigned in April 2026, pressing ⌘ + ; or Ctrl + ; branches off a conversation so you can ask a question mid-task. The flow of context goes one way: a side chat pulls context from the main thread, but it doesn't add anything back to that thread. Anthropic designed it that way to avoid misdirecting your tasks, so whatever you discuss in the side chat stays out of the main conversation.